"Do we verify `www.example.com`, `example.com`, or `accounts.example.com`?" The question comes from the systems administrator of a furniture retailer that is adding Claude account login. She has drafted three DNS tickets, one per hostname.

One proof handles all three. Under the domain rules for Sign in with Claude, a beta service, a domain is a hostname without a leading `www.`, and an OAuth app's domain is the domain of its homepage. A homepage at `https://www.example.com` gives the app the domain `example.com`. Once proven, that domain covers itself and its subdomains, including `accounts.example.com`, and it stays proven.

She can use the **Prove your domain** step in the checklist on the app's Claude Console page to set the homepage and get the TXT record. A DNS change can take up to 48 hours to take effect.